# Briefing: How Wiz Uses Claude

**Subject.** Wiz is a cloud security company. This briefing summarizes its use of Claude as reported in Anthropic's customer story on Wiz.

**Two layers of use.** Engineers work with Claude Code, Anthropic's coding tool. Separately, Wiz's broader AI platform, which includes its ASKI agentic platform and Mikaii assistant, is built on Claude models via Amazon Bedrock.

**Adoption.** More than 90% of Wiz engineers use Claude Code in their daily workflow. The company's top 100 contributors have seen a 1.5x increase in merged pull requests (PRs) since adopting AI coding tools; the story ties that figure to AI coding tools in general.

**Daily practice.** Use began with understanding unfamiliar code faster, then widened to reviewing code, planning architecture, and planning and executing new features. Engineers consult Claude Code before reaching out to colleagues. Individual developers run several instances at once, each on a separate feature, and some have left traditional IDEs entirely.

**Monitoring.** Custom MCP connectors that the team built for its monitoring systems allow Claude Code to help detect and debug issues in both production and test environments. A Claude-powered agent for watching production code, detecting bugs and anomalies, and raising issues before they escalate was under construction when the story was published.

**Team lead's view.** Liran Benodis leads the Data Security Posture Management team, which used Claude Code to port the Python PDF library pypdf to Go. He said that project "would never have happened without Claude Code." He also estimated the effect on capacity: "Nowadays, when we're planning our workload, we just multiply it. We can do 20 to 30 times the things we did before."